**I thought each `messages` call got its own fresh `task_budget`. My agent calls a tool, I reply with the output, and Claude seems to have less left. Bug?**

That's the intended behavior. Task budgets, in beta on the Claude API behind `task-budgets-2026-03-13` for models such as `claude-opus-5-6`, apply to an agentic turn: everything Claude does in response to one user message that carries no tool results. One turn often spans several requests. The first carries the user's message, and each later one resends the history with a tool result appended. All of them spend from one shared budget.

A message containing `tool_result` blocks continues the turn, even if you add text beside them. A user message with no tool results starts a new turn with a fresh budget, although today earlier turns' history still counts while it remains in the context.